**Pre-creating memory folders makes the worker refuse the session**

Adding a folder like `/mnt/memory/user-preferences/` to a provisioning script looks helpful, but it blocks work. On a self-hosted Claude Managed Agents host, a work item is refused when the mount path of one of its session's memory stores is already occupied. The path has to be free at session start, because creating the directory then, and removing it at session end, is the job of the SDK worker, `EnvironmentWorker`. Provisioning should stop at the parent directory, `/mnt/memory`.